An IP allowlist on a GitHub organization is one way that Claude's GitHub App can be blocked, and a block in any GitHub organization in a Claude Tag Bundle is a cause to check when repository requests keep failing. In the Claude Tag API, a beta limited to Claude Enterprise organizations, the symptom is a `503` that survives retries. Stop resending and inspect those GitHub organizations. Support is the next contact once both a GitHub block and data storage outside the US have been excluded.